**The extra `s` that the newest Claude Go SDK removes**

Six beta union fields carried an extra `s` in older v2 releases of the Claude Go SDK, and the latest release spells them without it. Four lose a trailing letter under Managed Agents: `OfBetaManagedAgentsAgent` (was `OfBetaManagedAgentsAgents`), `OfBetaManagedAgentsAdvisor` (was `OfBetaManagedAgentsAdvisors`), `OfBetaManagedAgentsMultiagentSelf` (was `OfBetaManagedAgentsMultiagentSelfs`), and `OfBetaManagedAgentsAgentWithOverrides` (was `OfBetaManagedAgentsAgentWithOverridess`). One loses it mid-name: `OfBetaManagedAgentsModelConfigsEffortBetaManagedAgentsEffortLevel` is now `OfBetaManagedAgentsModelConfigEffortBetaManagedAgentsEffortLevel`. Beta unions use `OfContainer` in place of `OfContainers`, a spelling that `MessageCreateParamsContainerUnion` retains. Only the `Agent` and `Advisor` fields have v2 constructors, which drop the `s` too.